**Design note: one mixed Message Batch, sorted afterward by `custom_id`**

*Question.* A job produces several kinds of Claude requests. Does each kind need a separate batch?

*Decision.* One batch holds them all. The Message Batches API, which processes Messages requests asynchronously at 50% lower cost, lets a single batch mix request types. The Claude Cookbook example of October 8, 2024 sent a simple question, an image analysis request, a request with a system prompt and a multi-turn conversation through one `client.beta.messages.batches.create(requests=batch_requests)` call, a beta method of the Anthropic Python SDK.

*Per-request settings.* Anything that distinguishes a request is written in that request's `params`. A system prompt goes in its `system` field, next to the other Messages parameters:

```python
{
    "custom_id": "system-prompt",
    "params": {
        "model": "claude-sonnet-5-5",
        "max_tokens": 1024,
        "system": "You are a helpful science teacher.",
        "messages": [{"role": "user", "content": "Explain gravity to a 5-year-old."}],
    },
}
```

*Matching answers to requests.* Items from `client.beta.messages.batches.results(batch_id)` repeat the `custom_id` chosen at creation, such as `question-0` or `system-prompt`, so the label ties an answer to the request that caused it. Each item also carries a `result`, and its `type` states that request's outcome.

*Outcome handling.* After the batch status reaches `"ended"`, the job still inspects every item individually, branching on `result.result.type` as the Cookbook example does.

| `result.result.type` | Action |
|---|---|
| `"succeeded"` | Read `result.result.message` |
| `"errored"` | Report that the request errored |
| `"canceled"` | Report that the request was canceled |
| `"expired"` | Report that the request expired |